**What body does `enrollment_url` expect?**

*Claude Platform on AWS. Do I still send the `action` object?*

Send no body at all. On Claude Platform on AWS, a Verification Portal enrollment link comes from this request rather than from `action_urls`, with the user profile's ID in the path and a beta header:

```
POST /v1/user_profiles/{id}/enrollment_url
anthropic-beta: user-profiles-2026-08-18
```

The response carries `url` and `expires_at`, the same fields that `action_urls` returns. In the SDKs and the CLI, the call lives in the beta namespace:

- Python SDK: `client.beta.user_profiles.create_enrollment_url()`
- TypeScript SDK: `client.beta.userProfiles.createEnrollmentURL()`
- CLI: `ant beta:user-profiles create-enrollment-url`